**If I switch my Zoom web app from `require-corp` to `credentialless`, I'll lose browser support, won't I?**

Not according to the Meeting SDK Web reference in the partner-built Zoom plugin in Anthropic's knowledge-work-plugins repository. It says the credentialless method has the same browser support as the method using `Cross-Origin-Embedder-Policy: require-corp`, and that it is more compatible with third-party content. Both are ways to enable SharedArrayBuffer, the shared-memory web API behind Zoom's advanced features. The credentialless method sends these headers:

```
Cross-Origin-Opener-Policy: same-origin
Cross-Origin-Embedder-Policy: credentialless
```

The opener policy matches the `require-corp` method, and only the embedder policy value changes.